**Comparing the three sample documents on Anthropic's healthcare page**

Anthropic's healthcare solutions page displays three Claude outputs made with illustrative data. They differ in input, data sources and closing step.

| | Prior authorization review | Appeal review | Ambient scribing note |
|---|---|---|---|
| Subject | Lung biopsy (CPT 32405) | Lumbar spinal fusion L4-L5 | Visit for persistent cough and fatigue |
| Main work | Validates provider NPI, CPT code, ICD-10 code and coverage policy, then checks medical necessity | Checks each policy criterion against evidence | Turns a visit recording into a clinical note |
| Sources named | NPI Registry MCP, ICD-10 Database MCP, CMS Coverage Database MCP, uploaded files | Audit trail of dated events | ICD-10 and NPI Registry connectors |
| Ending | Approve, with audit trail | Approve appeal, pending reviewer sign-off before member notification | Review flags, then signature |

NPI is a provider identifier, CPT codes name procedures, and ICD-10 codes name diagnoses. The MCP entries and connectors are the outside data sources that Claude consulted.

The appeal sample belongs to a use case that serves both sides of a denial. Anthropic says Claude helps providers build stronger appeals and helps payers process them faster.

The scribing sample belongs to a use case aimed at builders: Anthropic says health startups can use Claude's Developer Platform to create products for medical scribing, chart reviews and clinical decision support. The note is labeled "Generated in 47 seconds from 12-minute recording". Before signature it raises two flags. The medication flag asks for confirmation of the benzonatate dosage given the patient's history, and the billing flag reads "Verify E/M level matches documentation".